**camelCase or snake_case for the TypeScript message thread helper's options? I'd expect `maxTokens`.**

You'll use both styles, and `maxTokens` isn't the spelling. In `@anthropic-ai/sdk` (1.2.0 or later), the helper for the Messages API's message threads beta keeps API fields such as `max_tokens` and `cache_control` in snake_case. The helper's own option, `unsupportedRequestBehavior`, is camelCase.

```typescript
import Anthropic from "@anthropic-ai/sdk";

const client = new Anthropic();

const thread = client.beta.messages.thread({
  model: "claude-opus-5-6",
  max_tokens: 16000,
  cache_control: { type: "ephemeral" },
  system: "You help plan hiking trips.",
  unsupportedRequestBehavior: "continue_unthreaded",
});

await thread.send({ role: "user", content: "Plan a day hike." });
const reply = await thread.send({ role: "user", content: "What should I pack?" });
```

Each turn goes out through `await thread.send(...)`; the first call creates the thread and later calls continue it.